Every metric for a single web page, including its Search Console clicks, impressions and queries, can be retrieved in one call from inside Claude when the Rampify plugin is in use. For a broader check, Rampify also lets the user scan their site for SEO issues. Both capabilities appear in Rampify's listing in the Claude marketplace.